# Review notes: Channel instructions for a Claude Tag triage channel

A teammate's Slack request channel keeps receiving the same questions, so the team wrote a runbook. This is its own document of settled answers, here a Google Doc, which spares Claude Tag from working out an answer from channel history every time. The draft instruction read:

```text
Answer requests in this channel from our runbook.
```

**Comment 1: placement.** Put this standing guidance in the **Channel instructions** field on the channel's Configure page. The field works without any connection, and its text reaches each new session in the channel. If the runbook were short, the whole thing could be pasted there.

**Comment 2: point at the document and add a fallback.** The draft has no link and says nothing about uncovered requests. Suggested replacement:

```text
Answer requests in this channel from the team's triage runbook: <link to the runbook doc>. Read it before answering. If a request isn't covered there, mention <your on-call person's handle> so they can pick it up.
```

**Comment 3: access.** The link is only useful when an admin has connected the app holding the doc and the connection's account can see it. Confirm both.

**Comment 4: say what to skip.** Claude reads untagged messages in the channel and replies to some of them unprompted. The guidance should therefore name the cases Claude should leave alone with the same precision as the answers.

**Comment 5: runbook contents.** The document can sort requests three ways: those with a standard answer, those that route to an owner, and those the team answers itself.